Kwame's office PC has no fingerprint reader or face camera, yet his company now verifies devices before anyone steers a remote coding session. He carries a hardware security key and wonders where it helps.

The check is Trusted Devices for Claude Code Remote Control, which is off by default and available on Pro, Max, Ultra, Team, and Enterprise plans. His PC lacks a platform authenticator, meaning Face ID, Touch ID, or Windows Hello, so his options depend on the app.

In Claude Desktop, members without a platform authenticator sign in again when prompted. In a browser, they can sign in again or use a hardware security key they already added as a passkey. Kwame adds his key at claude.ai/settings/account#passkey ahead of time, then uses it in the browser when his sign-in passes 18 hours.